Copying a long hex string out of an editor has become a ritual for a student building a chess-opening tutor. Twice he has dropped a character while pasting it into his shell.

The string is the server API key of his self-hosted Claude Managed Agents development stack, stored as `CMA_SERVER__API_KEY` in the `.env` file beside `docker-compose.yml`. The `ant` CLI needs it in `ANTHROPIC_API_KEY`, and the shell can read it straight from the file:

```bash
export ANTHROPIC_BASE_URL=http://127.0.0.1:8400
export ANTHROPIC_API_KEY=$(grep '^CMA_SERVER__API_KEY=' .env | cut -d= -f2)
```

He runs this in a second terminal, opened in the same directory and reserved for `ant`. The value is the server's key, distinct from his Claude API key. His `docker compose` commands remain in the first terminal, because `docker compose up` in the second would pass these variables to the server, making it call itself instead of the Claude API.